`chat_cowork_unified_metrics` is an optional object on rows of the Claude API's beta List User Activity endpoint (`GET /v1/organizations/analytics/users`, Claude Enterprise plan, `read:analytics` scope). It records activity while a member had Chat and Cowork unified (Cowork's features inside claude.ai chat) turned on. In the example response, its `chat` part has the same fields as `chat_metrics`, the claude.ai activity object, and its `sessions` part has the same fields as `cowork_metrics`, the Cowork activity object. It is omitted where Chat and Cowork unified is not available.